Morning Note is the last of the four uses in the listing for Equity Research, a plugin in the Claude marketplace. Its example prompt is "Generate a morning note summarizing overnight developments and key catalysts". The note requested there has two kinds of content, a summary of what developed overnight and the key catalysts. This prompt names no particular company or sector.